Before each release, quality engineer Mei Lin has to show that her insurance company's claim-sorting feature still works. The team is debating whether to fix the steps in code or let Claude choose them, and she asks which design she could actually check.

For applications on the Claude API, workflows are far easier to evaluate and test. A workflow is a predefined series of calls to Claude, so the developer knows each exact step. An agent, where Claude gets basic tools and plans how to use them, is more challenging to instrument, test and evaluate, because the developer often doesn't know what series of steps it will execute.

Claim sorting has a known sequence, so Mei Lin argues for a workflow and writes checks for every call in it. Had the team chosen an agent, she would often be testing a path unknown in advance.